A click is usually all it takes to respond when Claude checks something before beginning a delegated task, because most of its questions come with a couple of options to pick from. Sometimes no option matches what the user wants, and in that case the user can reply in their own words. Both ways of responding apply to the clarifying questions that Claude Cowork asks ahead of the work.